# Questions developers ask about managed plugins in Claude Code

These answers are for people whose administrator controls Claude Code plugins through managed settings, the organization-wide policy.

**New plugins showed up in `/plugin`. Where did they come from?**
Your administrator probably listed them in the managed `enabledPlugins` key and registered their marketplace with `extraKnownMarketplaces`. Once such settings reach your machine, registration and installation are done no later than your next session.

**What is a marketplace?**
It is a plugin catalog. Claude Code retrieves it from a git repository, a URL, or a local path, and can install from it after it has been registered on the machine.

**Can I turn a required plugin off?**
Disabling it at your own scope won't prevent it from loading. Managed settings take precedence over every other scope.

**A plugin I know exists is missing from the marketplace listing. Why?**
One possible cause is a managed `enabledPlugins` value of `false` for that plugin. That value hides the plugin from the listing and blocks it at all scopes.

**Does `--plugin-dir` get around the policy?**
The flag loads a plugin from a directory on your disk, and only for that one session. A managed entry overrides a `--plugin-dir` copy that has the same name.

**Our policy enables an Anthropic plugin but never registers its marketplace. Is that a mistake?**
No. An `enabledPlugins` entry of the form `name@claude-plugins-official` set to `true` is enough to declare Anthropic's official marketplace. An explicit `extraKnownMarketplaces` entry is required only when the administrator wants `claude-plugins-official` on every machine while enabling none of its plugins.